Two routes lead to reasoning between tool calls on the Claude API, and only one of them involves an opt-in. A request that lets the model determine when and how much to think, as Claude Opus 5.6 always does, gets it without any header; that mode is adaptive thinking. A request that sets its own `budget_tokens` with `type: "enabled"` uses legacy manual extended thinking and has to add the beta header `interleaved-thinking-2025-05-14`, which Claude Haiku 4.5 honors and Claude Opus 4.6 does not benefit from. Either way, the resulting capability is called interleaved thinking.